Tearing down a component or app that uses the Zoom Meeting SDK on Android should include removing its listeners and subscriptions, and exiting should mean leaving the meeting and releasing SDK resources cleanly. Ahead of a release update, the quarterly version enforcement windows deserve another look. The Meeting SDK Android 5-Minute Preflight Runbook, part of the Zoom plugin for Claude, groups these items in its cleanup and upgrade check.